**Why a TracerProvider alone doesn't set up trace headers for the Anthropic TypeScript SDK**

*Doesn't creating an OpenTelemetry `TracerProvider` also set up header propagation? I expected that to cover `traceparent` on my Anthropic TypeScript SDK requests.*

It doesn't. `TracerProvider` from `@opentelemetry/sdk-trace` registers no propagator, the component that writes trace context into request headers. You register one yourself with `propagation.setGlobalPropagator(...)`, and the Anthropic TypeScript SDK uses that global propagator to send the `traceparent` and `baggage` headers.

```typescript
import { propagation } from "@opentelemetry/api";
import {
  CompositePropagator,
  W3CBaggagePropagator,
  W3CTraceContextPropagator,
} from "@opentelemetry/core";

propagation.setGlobalPropagator(
  new CompositePropagator({
    propagators: [new W3CTraceContextPropagator(), new W3CBaggagePropagator()],
  }),
);
```

Treat this as a separate step from `trace.setGlobalTracerProvider(provider)`: registering the provider does not perform it.